A high school teacher asks Claude to make his lecture slides look more polished, but he would like to see the options and decide himself rather than have a look picked for him.

Anthropic's theme-factory skill, in the anthropics/skills repository, gives Claude a four-step routine for styling a deck or other artifact that leaves the choice with him. First, Claude displays `theme-showcase.pdf` so he can see all the available themes, and it is told not to modify the file, only to show it. Second, it asks which theme to apply. Third, it waits for explicit confirmation of his choice. Fourth, once he has chosen, it applies that theme's colors and fonts to the slides. Under these instructions, the styling begins only after he has named and confirmed a theme.